**Preflight checklist: platform, header, model and environment for Claude Managed Agents**

Four things are worth confirming before you create a first session.

**1. Your platform offers the feature.** Claude Managed Agents has beta status on the Claude API, Amazon Bedrock, Claude Platform on AWS, and Claude Models on Google Cloud (Anthropic managed). On Amazon Bedrock, AWS operates the service and the built-in tools run in your AWS account or on your own machine, so follow AWS's documentation for setup there.

**2. You have the right beta header value.** It is `managed-agents-2026-04-01`.

**3. Your model ID is supported.** These twenty IDs are:

| Family | Supported model IDs |
| --- | --- |
| Fable | `claude-fable-5-2`, `claude-fable-5-1`, `claude-fable-5` |
| Mythos | `claude-mythos-5-2`, `claude-mythos-5-1`, `claude-mythos-5`, `claude-mythos-preview` |
| Opus | `claude-opus-5-6`, `claude-opus-5-5`, `claude-opus-5`, `claude-opus-4-8`, `claude-opus-4-7`, `claude-opus-4-6`, `claude-opus-4-5-20251101` |
| Sonnet | `claude-sonnet-5-6`, `claude-sonnet-5-5`, `claude-sonnet-5`, `claude-sonnet-4-6` |
| Haiku | `claude-haiku-5-5`, `claude-haiku-4-5-20251001` |

Two IDs carry a date suffix, `claude-opus-4-5-20251101` and `claude-haiku-4-5-20251001`, so copy those in full.

**4. You know where tools will run.** An environment sets the place where the agent's tools and code execute. The options are a cloud environment, in which Anthropic runs the sandbox (the agent's isolated workspace), and a self-hosted sandbox on your own infrastructure. Newcomers and anyone undecided should take the cloud environment. It is the default, and the quickstart, "Get started with Claude Managed Agents", uses it. Pick a self-hosted sandbox only if the tools must run on infrastructure that you control.